**Tagging, timezones, runtime caps and binary output in Snowflake API requests**

Several per-request needs in the Snowflake SQL API v2 are met by session parameters. Attaching audit text that shows up in `QUERY_HISTORY.QUERY_TAG` is the job of `QUERY_TAG`, empty by default. The timezone used by `TIMESTAMP_LTZ` and `CURRENT_TIMESTAMP` comes from `TIMEZONE`, and the server-side hard limit on runtime comes from `STATEMENT_TIMEOUT_IN_SECONDS`; both fall back to the account default. Switching binary columns from the default `HEX` to `BASE64` uses `BINARY_OUTPUT_FORMAT`. As the snowflake-api skill in Anthropic's claude-tag-plugins repository notes, all of them go as strings in the request's `parameters` object.

```json
"parameters": { "QUERY_TAG": "sql-api", "BINARY_OUTPUT_FORMAT": "BASE64" }
```